**What to rule out before relinking a customer**

Relinking suits a refresh token that expired or was used, a connection (the customer's link to your user profile) that ended, or an archived workspace. Two other explanations deserve a check first: a suspension of the customer's organization, and a problem on your side, which shows up as all customers' refreshes failing together, for example after a workspace is archived. These situations look alike in Linked billing, part of the Claude Platform OAuth beta, because each returns `invalid_grant` without saying which applies. Halt that customer's refreshes while you investigate.